Command hooks and local MCP servers in Claude Code are not confined by Bash sandboxing, the feature that places operating system limits on the shell commands Claude runs. Both run outside the sandbox and have the same access that you have. Commands that you exclude from the sandbox also run outside it. Turning on Bash sandboxing therefore doesn't restrict what a command hook or a local MCP server can do.